Kenji, a clinical researcher, would rather work on his analysis code in a desktop app than at a command prompt. He opens Claude Desktop and finds that he can't start a coding session there. His institution uses Claude Enterprise with the HIPAA configuration applied, which brings local-mode sessions under its Business Associate Agreement (BAA) with Anthropic.

What he wants is Claude Code in the Code tab of Claude Desktop. It is one of the three places that count as local mode, and the BAA covers it, so he can process protected health information there. It is off by default, though, and Kenji can't fix that as an ordinary member. An Owner has to open **Organization settings > Claude Code** and turn on **Desktop**. Features inside the Code tab that are marked Available become usable after that step.